The samples for running the SDK worker inside the sandbox were written around the environment key, which they read. They don't work unchanged in production with a self-hosted Claude Managed Agents server, because a session's container there must not receive `ANTHROPIC_ENVIRONMENT_KEY`. That key is valid for every session in the environment, so the container gets the single-session work item's secret. Adapt the samples before you deploy them.